# The commerce-builder Plugin: What It Contains and How It Works

commerce-builder is a Claude Code plugin kept in Anthropic's GitHub repository anthropics/commerce-agents. That repository defines two agents built on Claude: a shopping agent that a business embeds in its app for customers, and a merchant agent that its staff use to run the back office. The plugin helps a developer build either kind of agent on the repository's packages, or move an agent that already exists onto them.

It does this with ten parts, six skills and four commands. The commands are `/scaffold-commerce-agent`, `/add-commerce-flow <flow>`, `/author-commerce-evals` and `/review-commerce-agent`. The skills, each a set of rules for one area of the work, are `commerce-architecture`, `commerce-prompt-caching`, `commerce-ui-tools`, `commerce-trust-safety`, `commerce-evals` and `commerce-merchant-operations`.

Both kinds of part load in the same way: a skill or a command comes into play when the conversation matches its description. Commands have a second route as well, since a developer can type one directly. While a command runs, it reads the reference repo, meaning the commerce-agents code, which can be the current checkout, a local clone or a fresh clone. The plugin itself runs no code of its own.

The plugin's README also sets an order of authority between its instructions and the code they describe: "Where this plugin's text and the reference code disagree, the code is right." A developer who finds a skill saying one thing and the packages doing another should therefore treat the packages as correct.